Before signing off on a release, a QA engineer named Fatima asks which tests relate to a modified function and gets back a short list. She wonders whether running only those tests is enough.

If the list came from the Graphify plugin for Claude, she can't assume it is complete. Graphify's results reflect the coverage of the indexed graph, the map of code relationships in her workspace. The plugin's Claude Marketplace listing says that impact and test results "are not guarantees of complete coverage." A test or an affected file could therefore exist without appearing in the answer.

A similar limit applies to searching for symbols such as functions. Semantic symbol matches, which are made by meaning, are suggestions. Fatima can treat such a match as a candidate and check that it is the code she meant.